**Q: I lead a review rotation and want a comparison. Am I right that Graphite's Claude-powered reviewer commented on a smaller share of pull requests than human reviewers typically do?**

Yes, by the figures in Anthropic's Graphite case study. At the time of the case study, Graphite's AI code reviewer, which runs on Claude, provided actionable feedback on one in five pull requests. The case study compares that with what it calls the industry standard, under which one in three pull requests receives human comments, and it describes the reviewer's rate as nearing that level. Of the suggestions the reviewer did make, 67% led to code changes.